**`deniedModels` (Claude Code managed setting)**

`deniedModels` is a managed setting in Claude Code that admins use to block specific models. It relates to a second setting, `availableModels`, which is the list of models that are allowed. A model that `deniedModels` names is blocked even when `availableModels` allows it, so the block takes precedence where the two settings cover the same model. Anthropic announced it in a changelog entry titled "Admins can block specific models in Claude Code".